**Claude Mythos 5 + browser use + bedrock-runtime: supported?**

That combination isn't listed. On Amazon Bedrock (bedrock-runtime), the browser use tool, which lets Claude act on webpages in a browser your application runs, covers two Mythos versions through the Messages API: Claude Mythos 5.2 and Claude Mythos 5.1. Claude Mythos 5 is missing from that platform's supported models.

To stay on bedrock-runtime, pick Claude Mythos 5.2 or Claude Mythos 5.1. If you need Claude Mythos 5 itself, the Claude API lists it for browser use, and so does the platform named Amazon Bedrock, which is distinct from Amazon Bedrock (bedrock-runtime) and has its own set of models.